In which situation is doubling the cache write price worth it on the Claude API? There is just one: when the gap from one request's start to the next, for the same prefix, is between 5 and 60 minutes, as with a 20-minute wait for a reply or an agent's side-task. The setting for that window is the 1-hour prompt cache TTL (time-to-live):

```json
"cache_control": {"type": "ephemeral", "ttl": "1h"}
```

Even then, re-sending the prior request with `max_tokens: 0` on the 5-minute TTL tends to cost less on Claude Fable 5.2 and 5.1 and Claude Mythos 5.2 and 5.1.